The create-cowork-plugin skill in Anthropic's knowledge-work-plugins repository lists three security practices for anyone building a Claude Cowork plugin. Credentials should be supplied through environment variables. Remote servers should be reached over HTTPS. Tool access should follow least privilege, meaning that a component gets only the tools it needs. In its guidelines for MCP configs, the skill also says to document required environment variables in the plugin's README.